"Safety Correspondence" is how Enterprise Frontier Safeguards (EFS, in beta) refers to Safety Cases, Safety Notices, and your Safety Case Responses taken together. Your team can read it, and so can Anthropic. No matter where your Safety Cases are delivered, Anthropic also keeps its own record of Safety Correspondence. Authorized Anthropic personnel can read that record, and it contains no prompts or responses.